Before adding a line to cron, an engineer at a bridge construction firm runs the certificate refresh by hand on a day-old deployment, sees the word "skipping," and suspects a failure.

That output is expected. The renewal command for a Claude Enterprise MCP tunnel on Docker Compose is:

```bash
cd /path/to/mcp-tunnel && docker compose run --rm -T setup renew-cert --output=dir:/data --renew-before=720h
```

It renews the proxy's 90-day server certificate only when 30 days or less remain, the window that `--renew-before=720h` expresses. A new install is far from that point, so its log reads `server certificate not yet due for renewal; skipping`.

The manual run is the right first move: replace `/path/to/mcp-tunnel` with the deployment directory, run it once, and then schedule it daily. The command applies to the **Setup token** and **Your own CA** options; installs with their own server certificate don't use it.